**The thesis-tracker skill: an overview**

An investment thesis is the argument for holding a stock long or selling it short. Anthropic's GitHub repository anthropics/financial-services includes a skill named thesis-tracker that maintains and updates these arguments for portfolio positions and watchlist names. It belongs to the equity-research vertical plugin, and its instructions are in `plugins/vertical-plugins/equity-research/skills/thesis-tracker/SKILL.md`. Over time it tracks key data points, catalysts (upcoming events that could prove or disprove the thesis) and thesis milestones.

Three situations call for the skill: new information has to be worked into a thesis, the rationale for a position is under review, or someone wants to check that a thesis is still intact. Its description lists the phrases that trigger it: "update thesis for [company]", "is my thesis still intact", "thesis check", "add data point to [company]" and "review my positions".

The workflow has five steps:

1. Define or load the thesis.
2. Add to the update log.
3. Maintain the thesis scorecard.
4. Fill in the catalyst calendar.
5. Produce the output.

The last step yields a thesis summary in concise markdown or a Word document. It holds the scorecard, recent updates and the current conviction level, and it is meant to suit a morning meeting discussion, a portfolio review or a risk committee presentation.

According to the repository's README, nothing in it constitutes investment advice. Its agents draft analyst work product for review by a qualified professional, and every output is staged for human sign-off.